"Turning conversation into knowledge: how Slack builds human-agent teams" is a conversation with Jaime DeLanghe, who is Chief Product Officer at Slack. Claude Academy includes it in its collection on human-agent teams, meaning teams where people and AI agents work together as one. It appears with the insights from companies building such teams, alongside a piece on lessons from Anthropic.